**Q: Session created against a `self_hosted` environment in Claude Managed Agents. Who picks it up, and in what order do things happen?**

Your environment worker picks it up. That is a process on your own infrastructure serving the environment, which behaves as a work queue. In this beta feature, the sequence has three stages:

1. **Enqueue.** Anthropic adds the new session to the queue as a work item.
2. **Claim.** The worker takes the item, then downloads the agent's skills and the session's memory stores.
3. **Execute.** Claude, running on Anthropic's side, requests tool calls. The worker runs each one locally and posts the result back to Anthropic.

When no worker is connected, the session doesn't fail. It stays in the queue until a worker claims it.